An accountant using Samira's expense tracker asks for exports with a recognizable name and an extension, so that they are easy to file. Samira's tracker is an MCP App, an interactive UI that an MCP server renders in Claude, and she isn't sure where in the request a name belongs.

With `app.downloadFile` (`@modelcontextprotocol/ext-apps` 1.1.2 or later), the name comes from each file's `uri`. The last path segment becomes the saved file's name, so the `uri` should end with a name and an extension. This item in the request's `contents` saves as `report.csv`:

```ts
{
  type: "resource",
  resource: {
    uri: "file:///report.csv",
    mimeType: "text/csv",
    text: "item,amount\ntaxi,18\n"
  }
}
```

The extension matters in another way: Claude refuses files whose names end in a blocked extension, such as `.exe` or `.js`. An item with no `uri` makes the request malformed.